`agent.tools` is an array in the example response of Get Session Thread (Amazon Bedrock), a beta Managed Agents endpoint of the Claude API. Its single entry is a toolset of type `agent_toolset_20260401`. That entry has a `configs` array, empty in the example, and a `default_config` in which `enabled` is `true` and the `permission_policy` type is `always_ask`.

```json
"tools": [
  {
    "configs": [],
    "default_config": {
      "enabled": true,
      "permission_policy": {
        "type": "always_ask"
      }
    },
    "type": "agent_toolset_20260401"
  }
]
```